A pinned old version is a leftover to deal with after a risk detection fix in Claude Managed Agents. Coordinators and clients can pin a version of an agent, and any that pin the version from before the fix must be updated. This task belongs to **Update existing sessions**, the final step of investigating a flagged agent, which also covers the agent's sessions because they keep the tools that they started with.